If many questions in an MCP server evaluation come back wrong, the agent's feedback for each task is worth reviewing, and four aspects of the tools deserve a check. Tool descriptions should be clear and comprehensive, input parameters should be well documented, and error messages should be actionable. The amount of data the tools return may also be too much or too little. The evaluation guide of the mcp-builder skill, in Anthropic's anthropics/skills repository, gives this advice for low accuracy.